**Q: Why would getting good at agentic coding make a startup's own AI product any better? They seem like separate skills to me.**

A: "The Claude Code guide for startups" (August 20, 2026) connects them in Rule 5, "Prototype, dogfood, productionize." The rule rests on a flywheel that the guide found at the heart of many featured startups' development process: building with AI helps them create disruptive products with AI. Its argument is that developers who advance their agentic coding practices gain a stronger grasp of the model's capabilities, plus insight into how harness design evolves at the frontier. They can then apply what they learn to their own agents and products. Omni, Emergent and ClickHouse are the guide's examples for this rule.